`inferenceFoundryAuthFlow` is a managed-configuration key in Claude Desktop on 3P, shown in the app as "Entra ID sign-in flow". It is an enum, available since version 1.19367.0, and it decides how Entra ID sign-in runs when Foundry is the inference provider. Three values are accepted: `device-code`, which is the default; `browser`, which uses the system browser; and `broker`, which uses the operating system's identity broker.